**Labelling, subscribing, archiving and trashing a Linear issue**

Toggling a single label on a Linear issue is done with `issueAddLabel(id, labelId)` or `issueRemoveLabel(id, labelId)`. Subscriptions are handled by `issueSubscribe(id, userId)` and `issueUnsubscribe(id, userId)`. To put an issue in the archive and later restore it, the Linear GraphQL API has `issueArchive(id)` and `issueUnarchive(id)`. Sending an issue to trash, which the linear-api skill in claude-tag-plugins calls a soft delete, is the job of `issueDelete(id)`.

```graphql
issueDelete(id: "...") { success }
```